**New to this: I gave Claude a weather tool, but I got `stop_reason: "tool_use"` and no weather. Wasn't Claude supposed to run it?**

Running that tool is your application's job. In the Claude Messages API, `stop_reason: "tool_use"` means that Claude is calling a tool you need to run. Each call appears in `response.content` as a block of type `tool_use`, carrying the tool's `name` and its `input`.

The basic Python SDK pattern loops over those blocks:

```python
def execute_tool(name, tool_input):
    return f"Weather in {tool_input.get('location', 'unknown')}: 72°F"

if response.stop_reason == "tool_use":
    for block in response.content:
        if block.type == "tool_use":
            result = execute_tool(block.name, block.input)
```

Send each result back to Claude in a `tool_result` block so that it can write the final response. Requests that enable Resumable Messages (beta) follow that feature's steps instead.